An engineer at a shipping firm, Olamide, must connect a Claude Code plugin to a partner's enterprise API that accepts only clients presenting a certificate. He searches the server settings for a certificate field and finds none.

The MCP authentication reference in the plugin-dev toolkit (anthropics/claude-plugins-official) explains why. Mutual TLS (mTLS), where some enterprise services require client certificates, is not directly supported in Model Context Protocol configuration. The workaround is to wrap the service in a stdio server, launched through `command`, that handles mTLS itself:

```json
{
  "secure-api": {
    "command": "${CLAUDE_PLUGIN_ROOT}/servers/mtls-wrapper",
    "args": ["--cert", "${CLIENT_CERT}", "--key", "${CLIENT_KEY}"],
    "env": {
      "API_URL": "https://secure.example.com"
    }
  }
}
```

The certificate and key arrive as arguments from environment variables, and the service address is passed as `API_URL` in `env`.